**More room for Japanese instructions, and a narrower connection**

An operations manager in Osaka writes Claude's Slack channel instructions in Japanese and has hit the length limit. He also wants to connect an internal service while allowing only part of it.

The Claude Code 2.1.290 changelog lists two Claude Tag changes for him. The channel instructions limit is now 8,192 characters instead of bytes, so that non-English text gets the same room. A character count was also added beside Save on the Configure page, where he can watch his length.

For the service, there is a new optional Path prefixes field, available when creating a custom connection in an access bundle. If he fills it in, the connection's allow rule can cover only those paths instead of the whole host.